If a workspace's default inference geo changes, requests from some Claude Managed Agents (beta) agents follow the new default from then on. These are the agents that have no pin: for them, the geo in effect is whatever the workspace default is when each model request gets served. The pin they lack is `inference_geo`, an optional key next to `id` in the agent's `model` object, whose accepted values are `"us"` and `"global"`.